**The three paths by which Claude Tag joins a Slack channel with no inviter**

Claude Tag's uninvited joins come from exactly three paths:

1. **Add to channel**: a member selects this button on a channel Claude suggested in a direct message.
2. **Approve and post**: a member selects this on a message Claude drafted in a direct message for a public channel it wasn't a member of.
3. **Auto-join channel pattern**: a public channel's name matches a pattern an admin set.

Slack's audit log records no inviter for any of the three. Apart from them, Claude doesn't join channels unprompted.